**Handing a risk finding to a coding assistant**

*Can I get help fixing a risk detection finding in self-hosted Claude Managed Agents without writing up the problem myself? I work in Claude Desktop rather than a terminal.*

Yes. On a finding, look under **Fix with Claude Code** and use **Open in**, which sends a prompt for the fix either to Claude Code in the terminal or to Claude Desktop. The prompt asks Claude Code to do three things: confirm the finding, propose the smallest change, and wait for your approval. Two kinds of fixes have no prompt, namely those that change a memory and those that pause an agent. You make those yourself.